**`GET /rest/api/3/field` in the Jira Cloud REST API**

`GET /rest/api/3/field` returns every field in Jira Cloud, both system fields and custom ones, and each entry carries an `id`, `key`, `name` and `schema`. Custom fields follow the naming pattern `customfield_NNNNN`. Its companion, `GET /rest/api/3/field/search`, narrows the list with three params: `query`, `type` (either `custom` or `system`) and `orderBy`. Both endpoints are documented in the reference of the jira-api skill, which belongs to the jira plugin in Anthropic's claude-tag-plugins repository.

```
GET /rest/api/3/field
GET /rest/api/3/field/search?type=custom
```